**Replacing a tool definition append-only by renaming it**

A changed tool can reach an ongoing Claude API conversation in append-only form if it arrives as a differently named tool. This helps on models with preserved thinking, such as Claude Haiku 5.5, which check replayed thinking against the tools and history that produced it. The revised definition gets a fresh name and `defer_loading: true`. A `tool_addition` then announces it, and a `tool_removal` retires the previous name. The beta behind this route is `mid-conversation-tool-changes-2026-07-01`. Where the `inline-tools-2026-09-15` beta is unavailable, freezing the tool's text for the conversation is simpler and is the recommended choice.